Elena's agency generated voice guidelines for a client last spring. The client has since shared new materials, and she wants to regenerate the guidelines without losing the earlier version.

Tribe AI's Brand Voice plugin for Claude Cowork covers this in the final step of `/brand-voice:generate-guidelines`. The command saves the finished guidelines to a fixed location inside the user's working folder:

```
.claude/brand-voice-guidelines.md
```

If a file already exists there, Claude archives it first and then writes the new one. Elena's spring guidelines are therefore archived rather than simply overwritten. The save depends on her having a working folder selected for the session; without one, the command warns at the outset that the guidelines cannot be saved to a file.